Some turns can fail on self-hosted Claude Managed Agents when the model gateway you run inserts too many caching breakpoints into the server's model calls. How many is too many follows from the server's provider setting. A server still on the default `anthropic` provider leaves the gateway no room to insert any, while a server with `inference.provider` set to `gateway` allows a single one. Review the gateway's handling of `cache_control` breakpoints against those numbers.